# Pull request review: checking in the bucket's Terraform folder

**Context:** The pull request stores the folder holding `customer-bucket-setup-gcs.tf`, which creates a Google Cloud Storage bucket for customer-owned storage in Enterprise Frontier Safeguards (beta). It adds this setup script:

```bash
gcloud auth login
gcloud services enable storage.googleapis.com --project acme-claude-storage

terraform init
terraform apply \
  -var "project_id=acme-claude-storage" \
  -var "project_number=123456789012" \
  -var "bucket_name=acme-claude-retention" \
  -var "region=us-east5"
```

**Missing login.** Follow `gcloud auth login` with `gcloud auth application-default login`.

**Missing services.** Three need enabling with `gcloud services enable` and `--project`. You have `storage.googleapis.com`; add `cloudkms.googleapis.com` and `iam.googleapis.com` before `terraform init`.

**Missing variable.** The apply takes five `-var` values, and `organization_id` is absent. Copy the complete command from the Claude Console dialog now. It stops being displayed after **Test setup** passes or the bucket is activated through the Admin API, so the saved command and the whole folder both need keeping.

**README line "answer yes at the prompt."** That is too loose. A first apply earns a `yes` only for `Plan: 42 to add, 0 to change, 0 to destroy.` Otherwise the operator answers `no`, downloads the file again over the old one, and repeats both `terraform` commands. If the plan is still different, the next stop is the Anthropic account team.

**Diff to the `.tf` file.** Your commit strips `prevent_destroy` "to simplify teardown." Revert that, since removing it is off limits.

**README line "if a grant looks stuck, recreate it."** Delete this advice. Neither `terraform taint` nor `terraform apply -replace=...` may be run on a grant. Changing what the file created can lose data or end Anthropic's access to the bucket.

Requesting changes.